After installing the Zoom plugin for Claude, a freelance developer looks for a command that opens its Linux bot guidance. He sees slash workflows such as `/start` and `/build-zoom-bot`, but none for the Linux material, and wonders whether something failed to install.

The explanation is in the front matter of the `meeting-sdk/linux` skill, which marks it as not user-invocable and instead lists trigger phrases describing the topics it covers:

```yaml
name: meeting-sdk/linux
user-invocable: false
triggers:
  - "linux meeting bot"
  - "headless zoom bot"
  - "meeting sdk linux"
  - "zoom raw recording linux"
  - "meeting transcription bot"
  - "zoom docker bot"
  - "pulseaudio zoom"
  - "meeting sdk raw data"
```

These phrases mark out the territory of the skill, from Docker bots and PulseAudio to raw recording and transcription. For something he can call directly, the Zoom plugin offers `/build-zoom-bot`, which builds bots, recorders and real-time meeting processors.